**I ran a `DELETE` against the wrong project through the Compliance API. There's a grace period, right?**

Unfortunately not. A hard delete through Anthropic's Compliance API is permanent and has no recovery window, and the API does not include hard-deleted content afterward.

Content that your organization's retention policy has removed is equally out of reach: once retention removes it, the Compliance API can't return it.

Both limits are handled ahead of time. In any workflow that might issue a hard delete, retrieve and archive the target content first. For chat and file content that you want to keep longer than your retention policy allows, export it before the retention window expires.